**`--load-rate` under `--load-churn`**

`--load-rate` paces something slightly different when an MCP Inspector load run also uses `--load-churn`, the mode where workers repeatedly open and close sessions. It paces a session's turn, and the connect is part of that turn. A slow handshake therefore pushes calls off the evenly spaced grid that the rate defines. Scheduled slots missed because a connect failed or finished late are reported as `droppedSlots` in the summary.